Status `429` on a Claude Managed Agents (beta) endpoint signals that the caller's organization has exceeded a rate limit. The body follows the standard Anthropic API error envelope, with `error.type` set to `rate_limit_error`, a human-readable `message` and a `request_id`. Alongside the body comes a `retry-after` header, whose value is the number of seconds to wait before sending the request again.

```json
{
  "type": "error",
  "error": {
    "type": "rate_limit_error",
    "message": "..."
  },
  "request_id": "req_..."
}
```